`claude-opus-5-6` and `claude-sonnet-5-6` are the IDs of two models that Anthropic launched on December 21, 2026, each built for a different kind of job. Claude Opus 5.6 is built for long-running agentic coding and knowledge work. Claude Sonnet 5.6 is built for well-scoped coding, agent, and enterprise workloads. One condition comes with Claude Opus 5.6: it requires 30-day data retention unless the organization is eligible to use it with zero data retention (ZDR).